Checking how Facebook and Instagram spending paces toward month-end against the monthly budget is one part of a budget review. Other parts are campaign or ad set budgets, how the spread of budget compares with results, the bid strategy, and cost or ROAS goals, where ROAS means return on ad spend. In the Claude marketplace plugin Meta Ads Skills by PaidSync.ai, this review is the job of `meta-budget-bid-review`.